**`CLAUDE_BASH_MAINTAIN_PROJECT_WORKING_DIR`**

`CLAUDE_BASH_MAINTAIN_PROJECT_WORKING_DIR` is a Claude Code environment variable that makes Claude Code return to the original working directory after each command run in the main session. It covers both Bash and PowerShell commands. Like other Claude Code variables, it can be set in your shell before launching `claude`, or under the `env` key of a `settings.json` file.